**System prompt requests for progress updates**

A system prompt request is a documented remedy for sparse progress updates, the short notes that Claude writes between tool calls (beta, Claude API). Supported models, Claude Fable 5.1 and Claude Sonnet 5.6 among them, write fewer of these notes at higher effort and during long chains of tool calls. A developer counters that by asking for updates in the system prompt. The limits on the blocks still apply: at most 1 update comes before each tool call, and Claude remains able to skip any of them.